**Deriving per-tenant clients from one base client**

*If I clone a Claude client and hand the clone a different kind of credential, do I trip the one-credential rule? And what carries over?*

You don't trip it, because the new credential replaces the old one. In the Python `anthropic` SDK v2, `copy()` and `with_options()` make that swap whichever kind either credential is. In the TypeScript `@anthropic-ai/sdk` v1, this call no longer needs `apiKey: null` beside it:

```typescript
client.withOptions({ authToken })
```

Python has a side effect to know about. A base URL and headers that came from the old credential's config or profile are dropped with it, and those of the new credential apply. A base URL that you passed yourself stays on the copy.